**Does a Managed Agents memory store keep any history? My agent overwrote a note and I want to see what it used to say.**

Yes. In Claude Managed Agents (beta), a memory store is workspace-scoped persistent memory that survives across sessions, and each text document inside it is called a memory. Every mutation of a memory is recorded as a memory version: an immutable snapshot whose ID begins with `memver_`. Versions are the surface for auditing changes and rolling them back.

To find the earlier text, list the versions with `GET /v1/memory_stores/{memory_store_id}/memory_versions`, filter by the note's `memory_id`, and fetch the version from before the overwrite, which returns its full `content`. These requests use the beta header `agent-memory-2026-07-22`.